**We blocked `code.claude.com` in a Claude Tag bundle. Does that cover people working at claude.ai/code, or just Slack?**

It covers them when the bundle's **Everywhere** switch is on. Behind Claude Code's self-hosted Agent Proxy (beta), sessions outside Slack that run on a person's own claude.ai account get the bundle's block under that condition. Examples are claude.ai/code sessions and cloud scheduled tasks.

A bundle's block reaches only the sessions that the bundle applies to. To block the Anthropic hosts that are allowed by default in sessions with or without a bundle, write a request hook for the proxy, and check how the hook matches hosts.